**Q: I maintain a Claude Code plugin in a third-party marketplace. I edited the listing, but users don't seem to get the change. Also, one user's download is failing. Any idea why?**

Two changes in Claude Code 2.1.340 may explain this. Since that release, most edits to a plugin's listing in a third-party marketplace reach users only with a new version or a reinstall. Publish a new version, or have users reinstall the plugin.

For the failed download, look at git. Since 2.1.340, plugin downloads fail when git can't apply an address rewrite (`insteadOf`) from the user's git template, so that user should check for such a rewrite in their template.